**`/v1/messages/count_tokens` in `error` mode rejects mismatched thinking**

`/v1/messages/count_tokens` applies the Claude API's preserved-thinking check, which requires a replayed `thinking` block to match the conversation that produced it on models such as Claude Sonnet 5.5 and Claude Fable 5.2. With `thinking.block_binding.prefix_mismatch_behavior` set to "error", a mismatched block gets the same 400 that `/v1/messages` returns. The `anthropic-thinking-prefix-mismatch` diagnosis header accompanies it when present, though that header is unpublished and may change or stop without notice. Harnesses that count tokens ahead of each request meet the error at the count.